**Worked example: reading an organization webhook with Terraform**

Suppose an Anthropic organization already has a webhook endpoint, an HTTPS URL that receives signed event requests, and a Terraform configuration needs its details. The Anthropic Terraform provider, which is in public beta, offers the `anthropic_beta_organization_webhook` data source for this.

```hcl
terraform {
  required_providers {
    anthropic = {
      source = "anthropics/anthropic"
    }
  }
}

variable "webhook_endpoint_id" {
  type = string
}

data "anthropic_beta_organization_webhook" "example" {
  webhook_endpoint_id = var.webhook_endpoint_id
}
```

The data block sets `webhook_endpoint_id`, the endpoint's ID as a String, and no other argument is required.

This example leaves out `betas`, the optional List of String argument. Even without it, the data source sends `webhooks-2026-10-07` in the `anthropic-beta` header, because that value is always sent, along with the provider's own `betas`. Setting `betas` on the data block would add further values to the header on top of those.

After the read, the event types delivered to the endpoint are in `enabled_events`, a Set of String. The delivery address is in `url`, a String that the schema marks Sensitive. The other read-only attributes are `id`, `name`, `description`, `state`, `disabled_reason`, `created_at` and `updated_at`.

If the endpoint was given no label and no notes, `name` and `description` both come back as empty strings. The `created_at` and `updated_at` values use RFC 3339 format.